**Python example for a header-only secret in a Managed Agents vault?**

With the Python SDK for Claude Managed Agents (beta), create an `environment_variable` credential and pass `injection_location` with only `header` enabled. That object selects which request parts receive the real secret in place of the sandbox's placeholder. Here `client` is the SDK client and `vault` is an existing vault, the collection of credentials for one end user.

```python
env_credential = client.beta.vaults.credentials.create(
    vault_id=vault.id,
    display_name="Notion API key for sandbox",
    auth={
        "type": "environment_variable",
        "secret_name": "NOTION_API_KEY",
        "secret_value": "ntn_your-secret-here",
        "networking": {
            "type": "limited",
            "allowed_hosts": ["api.notion.com"],
        },
        "injection_location": {"header": True},
    },
)
if env_credential.auth.type == "environment_variable":
    location = env_credential.auth.injection_location
    print(f"header: {location.header}, body: {location.body}")
    # header: True, body: False
```

Although the call never mentions `body`, the output includes it. Responses always carry both fields with their resolved values, so you can read back the effective configuration.